A game studio maintains three internal bots, for bug reports, build status and asset lookups. Each has its own copy of the same plumbing: ask the model, run whatever function it requests, hand back the output, and ask again. The team is tired of maintaining the copies.

Claude Platform offers the tool runner, which runs this tool loop on the developer's behalf. It is the alternative to writing the loop by hand against the Claude API.

The hand-written version for an agent with thinking sends a request and appends the whole response, thinking blocks included, to `messages`. While `stop_reason` is `tool_use`, it runs each requested call, returns the outputs as `tool_result` blocks in a user message, and sends again. The tool runner performs that same cycle of sending requests, running tool calls and returning results, so it fits what the studio's three bots each rebuilt.